# Worked Example: Creating, Retrieving and Archiving a Tunnel Certificate

A developer has been using Anthropic's Admin API endpoints at `/v1/organizations/tunnels` and is now writing code for the Tunnels API, which supersedes them. The older endpoints stay available during a migration window. Since the Tunnels API is a research preview, each request below includes the header `anthropic-beta: mcp-tunnels-2026-06-22`, and the developer notes that the API may change without a deprecation period.

The examples show only the method, the path and the beta header. In the paths, `{tunnel_id}` stands for the tunnel's identifier and `{certificate_id}` stands for the certificate's identifier.

**Step 1: create the certificate.** Create Tunnel Certificate is a `POST` to the tunnel's `certificates` path. Only the tunnel's identifier appears in it.

```http
POST /v1/tunnels/{tunnel_id}/certificates
anthropic-beta: mcp-tunnels-2026-06-22
```

**Step 2: retrieve that one certificate.** Get Tunnel Certificate switches the method to `GET` and appends the certificate's identifier.

```http
GET /v1/tunnels/{tunnel_id}/certificates/{certificate_id}
anthropic-beta: mcp-tunnels-2026-06-22
```

**Step 3: archive it.** When the developer later decides to archive the certificate, the call is Archive Tunnel Certificate. It returns to `POST` and adds a final `/archive` segment after the certificate's identifier.

```http
POST /v1/tunnels/{tunnel_id}/certificates/{certificate_id}/archive
anthropic-beta: mcp-tunnels-2026-06-22
```

Across the three steps the path grows by one segment each time: first `certificates`, then `{certificate_id}`, then `archive`.